Weekly scans suit actively developed services as a default, and a large or mixed repository can have its scan narrowed to one directory or branch. Schedules are set project by project, after the security lead has grouped connected repositories by repo, service or team. Scheduling follows a baseline: a full scan of the most critical repositories, even those that other tools or earlier models already checked, which will probably turn up issues in code thought to be clean. This is how Anthropic's AI-native SDLC playbook of August 2026 advises rolling out Claude Security.